An infrastructure engineer has a VPC endpoint for Amazon Bedrock already running and wants the desktop app to use that address. His first idea was to rewrite hostnames on each laptop by hand.

Claude Desktop on 3P offers `inferenceBedrockBaseUrl` for this, a string key labeled **Bedrock base URL** and available since version 1.2581.0. It is meant for VPC endpoints or gateway proxies. He enters `https://` and the host, plus any path that the host needs. Amazon's Bedrock Mantle hosts need the path `/anthropic`.

A value set in an MDM profile, the local configuration file or the Enterprise Admin Console applies without approval. A value delivered by a bootstrap server faces two extra limits by default: the user must approve it unless machine-scoped device management set that server's address, and it must share the origin of `bootstrapUrl` unless `bootstrapOidc` is set.